Volunteer moderators on a knitting forum label posts "meh", "iffy" or "nasty", and no two of them mean the same thing. The developer wants Claude to produce a label that code can compare and that has one stated meaning.

The prompt of `assess_risk_level`, the Python risk-scoring example in Anthropic's content moderation guide, defines four numbered steps. The number expresses Claude's confidence that the message should be moderated under the unsafe categories that the developer listed earlier in the prompt.

```text
Assign a risk level based on your confidence that the user's message should be moderated
based on the defined unsafe categories:

0 - No risk
1 - Low risk
2 - Medium risk
3 - High risk

Respond with ONLY a JSON object, using the format below:
{
  "risk_level": <Numerical field denoting the risk level>,
  "categories": [Comma-separated list of violated categories],
  "explanation": <Optional. Only include if risk level is greater than 0>
}
```

Claude is asked to put the number in `"risk_level"` and to add `"explanation"` only for levels 1 to 3. A friendly post about yarn rated 0 should therefore come back without an explanation.